The endpoint `DELETE /v1/files/{file_id}` serves two cases in the Claude Files API. On a live file, it removes the file ahead of any scheduled expiration. On an expired file, it clears the metadata at once instead of after the 30-day window. Deleted files cannot be recovered, and deletion follows Anthropic's data retention policy. API access ends shortly after the call, though the file may persist in active Messages API calls and associated tool uses. The Python SDK equivalent:

```python
client.files.delete(file_id)
```